Claude Platform on AWS and the Claude API share the widest support for the tool runner, the Anthropic SDK helper that executes a developer's tools when Claude calls them. Each of the two lists it for the Messages API and also for Managed Agents. All four platform and API combinations are in beta and cover all models. With Managed Agents, the helper is the session tool runner in the Python, TypeScript and Go SDKs, and the session runs the agent loop.